**Q: Porting the Chat SDK × Managed Agents quickstart to a webhook platform like Slack. I can keep using the session ID as the conversation ID, yes?**

No, that shortcut only works on web. In the web version, the browser page creates the Managed Agents session first and uses the returned session ID as the conversation ID. A webhook surface has no browser to do that step.

After porting, the handler has two new jobs. It creates a session for each new platform thread, and it keeps the mapping between that thread and its session. The quickstart suggests holding the mapping in thread metadata or in a small table.